# Three kinds of import in Claude Desktop, October 2026

Claude Desktop has several features named "import", and two releases in October 2026 changed three of them. They differ in where the material comes from and who controls it.

**Claude.ai chat history into a third-party deployment.** Version 2.26454.0 (2026-10-06) added `claudeAiImport.allowedOrganizationUuids` for third-party (3P) deployments. The key listed the Claude.ai organizations that users were allowed to import chat history from. Setting it had two further consequences: signing in to Claude.ai became the only way to import, limited to organizations on the list, and importing from a file was turned off.

**A computer's material into its new organization.** The key `claudeAiImport.automatic3pImport` concerns a computer in a third-party deployment that moves to a new organization. Version 2.31226.0 (2026-10-08) widened what it brought along to include:

* Cowork artifacts, projects, memory and global instructions
* scheduled tasks from both Cowork and Code
* uploaded plugins and saved skills
* optional plugins the user had on, when they came from the organization's plugins directory or from a marketplace served from its gateway's or bootstrap server's own address

**Third-party history through Settings > Import.** Also in v2.31226.0, Settings > Import began to offer skills and local MCP (Model Context Protocol) servers, provided that importing the computer's third-party history was on. The two were handled differently. Skills saved in Claude (third-party) uploaded to the user's own skills automatically. A local MCP server could be added and started only after the user confirmed the command and the settings that it ran with, and that confirmation applied to each server.